Skills in Claude Code are packaged expertise, workflows and repeatable tasks. The decision framework of claude-automation-recommender (claude-code-setup plugin, anthropics/claude-plugins-official) recommends them in six situations: document generation (docx, xlsx, pptx, pdf, also available in plugins), frequently repeated prompts or workflows, project-specific tasks with arguments, applying templates or scripts to tasks since skills can bundle supporting files, quick actions invoked with `/skill-name`, and workflows that should run in isolation using `context: fork`.